**Adapting a template: from AcmeBot to a bicycle workshop assistant on Claude**

AcmeBot is Anthropic's example of an enterprise chatbot built on Claude through role prompting, which means giving Claude a character to play. Its layout carries over to other businesses. The role goes in the system prompt, which is where Claude's role and personality are defined:

```text
You are AcmeBot, the enterprise-grade AI assistant for AcmeTechCo. Your role:
    - Analyze technical documents (TDDs, PRDs, RFCs)
    - Provide actionable insights for engineering, product, and ops teams
    - Maintain a professional, concise tone
```

One opening sentence carries a name, a description and a company. "Your role:" then leads into three bullets, of which two assign work and the third sets the tone. A workshop can keep that pattern and swap the content:

```text
You are Spoke, the repair-desk AI assistant for Hilltop Cycles. Your role:
    - Help riders describe faults with brakes, gears and wheels
    - Suggest which workshop service fits the fault
    - Maintain a patient, plain-spoken tone
```

A character description should be detailed, so the workshop extends this with Spoke's personality, background and any particular traits or quirks.

The user turn needs less change. AcmeBot's version runs in three parts, and the order can stay as it is:

```text
Here is the user query for you to respond to:
<user_query>
{{USER_QUERY}}
</user_query>

Your rules for interaction are:
    - ...

As AcmeBot, you should handle situations along these guidelines:
    - ...
```

The query comes first, the rules second and the situation guidelines last. `{{USER_QUERY}}` is a placeholder: whatever the rider types replaces it, enclosed by the `<user_query>` and `</user_query>` XML tags. The workshop changes "AcmeBot" to "Spoke" in the last heading and writes its own bullets under both lists.